**Q: How does `server.json` tell the MCP Registry whether my package is Python, Rust or something else?**

Through the `registryType` field. `server.json` is the file that describes your Model Context Protocol (MCP) server to the MCP Registry (currently in preview). It has a `packages` array, and each entry there names its package type in `registryType`:

- npm packages use `"npm"`.
- PyPI packages use `"pypi"`.
- NuGet packages use `"nuget"`.
- Cargo (Rust) packages use `"cargo"`.

The field sits inside the package entry, not at the top level of the file. A PyPI entry, for instance, reads:

```json
{
  "packages": [
    {
      "registryType": "pypi",
      "identifier": "database-query-mcp",
      "version": "1.0.0",
      "transport": { "type": "stdio" }
    }
  ]
}
```